The Claude Cookbooks issue guidelines describe four stages that follow the submission of an issue to anthropics/claude-cookbooks. In Triage, maintainers label and categorize the issue. In Discussion, they may ask clarifying questions. Decision applies to proposals, where maintainers indicate whether the idea fits their roadmap. In Action, accepted items get scheduled for work or PR (pull request) review.